**Submitting an intent.md without knowing Git**

Someone in claims operations who has never used Git can still get an `intent.md` proto-spec into version control. After the intent repository has been created, that person works in claude.ai or Cowork, and Claude makes the Markdown commit for them. Anthropic's AI-native SDLC playbook makes this possible through a connector between Claude and the version-control system, such as GitHub.